**Q: A colleague told me that with all safeguards on, Anthropic measured zero successful prompt injections across every new model in Claude in Chrome. True?**

Not quite, since one model had a small nonzero rate. Anthropic reported results on August 26, 2026 from its evaluation built on stronger attacks sourced by professional red-teamers. With probes (which scan web content for injected instructions) and the safety classifier (which checks actions before they run), no attacks succeeded against Claude Sonnet 5, Claude Opus 5 or Claude Mythos 5. Against Claude Fable 5, 0.3% of attacks succeeded. Anthropic said it had manually verified that all successful breaks were in low-severity scenarios and that it was working to mitigate them.